**Why `query()` can reject a skills list (Claude Agent SDK)**

A Claude Agent SDK call to `query()` can be refused before any session begins because of a single entry in the list of allowed skills. Each entry has to be usable as an exact skill name, so a wildcard is the wrong way to ask for everything. When the goal is to open all discovered skills to Claude, replace the list with the string `"all"` as the value of the `skills` option. In TypeScript:

```typescript
const options = { skills: "all" };
```